**Reading Tidio's numbers: a guide to the Lyro figures**

Anthropic's customer story about Tidio gives several figures for Lyro, Tidio's Claude-powered AI agent. They measure different things and should be kept apart.

- **Up to 90%.** This is the share of customer inquiries that e-commerce businesses can resolve automatically with Lyro. It is an upper figure, as the words "up to" indicate.
- **71%.** This is the automation rate Tidio achieved in its own customer support, covering live chat and email. It describes Tidio's support operation, not those of its customers.
- **50%.** This is the threshold in Tidio's risk-free guarantee. If the automation rate is below 50%, customers pay nothing.
- **700%.** This figure is not an automation rate. It is the growth in Lyro adoption over one year.
- **Over 2 million.** This is the number of customer conversations resolved through AI automation.

The 71% figure did not come with job cuts at Tidio, according to CTO Marcin Gwizdała. He said the company did not reduce its workforce, and that support agents took on more ambitious tasks than explaining yet again why someone cannot log in.

Put together, the three automation percentages serve three purposes. The 90% figure states the most that Lyro is said to resolve for e-commerce businesses, the 71% figure reports what Tidio reached internally, and the 50% figure marks the level under which a Tidio customer owes nothing.